Start by tallying how long a conversation sits idle between one Claude API request and the next. Suppose roughly 1 in 20 of those gaps lasts between 5 minutes and an hour and few go longer: that points to the 1-hour prompt cache. Requests only seconds apart point to the 5-minute default, and so does traffic where about 60% or more of the over-5-minute pauses also pass an hour. These are the any-model cache duration rules, and they yield whenever a model-specific rule matches the model in use.